## Which off-connection sessions report from a managed computer

On a computer whose managed settings name the organization, Claude Code sessions that bypass the Enterprise Admin Console connection differ by credential. The organization's OpenTelemetry collector receives data from sessions on a developer-configured cloud provider or a saved Claude Console key. It receives none, and neither does a collector in the computer's managed settings, when the session can make model requests with a claude.ai login or `CLAUDE_CODE_OAUTH_TOKEN`. Versions 2.1.331 to 2.1.333 of Claude Code were the exception: sessions able to use that login or token also sent to the organization's collector.